A property management company lets Claude create maintenance tickets through tool calls to its MCP server. To save time, the developer skips any check on the caller and lets through every request whose source address belongs to Anthropic, reasoning that such a request must come from the company's own account.

That reasoning is wrong. Anthropic's outbound IP addresses, the fixed ranges `160.79.104.0/21` and `153.61.208.0/20` from which Anthropic sends requests to your systems, are shared by all Anthropic customers. A request from one of them shows that it came through Anthropic. It doesn't show which customer sent it.

The developer can keep the allowlist if the firewall restricts connections from Anthropic services, but the addresses shouldn't be the only access control. The ticket server needs another control alongside the IP rule to decide who may create tickets.